A startup's operations lead is about to let an AI agent work against the company's phone system. She worries it might buy numbers or push changes to production on its own.

Twilio's Michael Carpenter settled this before writing any business logic for the Feature Factory, his Claude Code project. His rule was "CLI is for humans. MCP is for agents."

The Twilio CLI, its command-line tool, deploys functions, purchases phone numbers and manages infrastructure. Carpenter's reasoning was that those operations cost money, change production state and are hard to reverse. The MCP server, which wraps Twilio APIs as tools for the agent, got a narrower job: it reads logs, sends test messages, checks call status and validates configurations. It never invokes CLI commands.